**Q: We launch soon and honestly haven't settled our community rules. They'll probably be rewritten several times. Should we hold off on automating moderation?**

Unsettled rules are actually a reason to moderate with Claude. Policies that are likely to change or evolve over time are one of the key indicators for using Claude rather than a traditional machine learning (ML) approach.

The concern makes sense for traditional ML: once such a system has been established, changing it is laborious and data-intensive. Claude works differently. As your product or your customers' needs evolve, it can easily adapt to changed or added moderation policies without extensive relabeling of training data, which is the work of re-tagging past examples to match the new rules.